An organization that wants Claude to follow its own playbook and risk tolerances in a given practice area can add a plugin and configure it to match. Contract review, triage of NDAs (non-disclosure agreements), and compliance workflows are among the areas covered, and Anthropic says there are others. These configurable, practice-area additions are what the Claude for legal teams page calls legal plugins.